The `ncr-writeup` skill in Anthropic's Claude for Manufacturing plugin keeps customers apart when a nonconformance affects more than one of them. It writes separate containment entries and a separate notification for each customer and never merges them. Its reference gives three reasons: the contractual clocks differ, the contacts differ, and one customer must not appear in another's notification.